**Will Claude build the whole LBO in one go, or do I get to review it along the way?**

Anthropic's lbo-model skill (model-builder plugin, financial-services repository) tells Claude to stop and verify with you after each major section:

- **Sources & Uses:** it shows the balanced table and confirms the plug, the balancing item.
- **Operating Model/Projections:** it shows the projected P&L and confirms growth rates and margins.
- **Debt Schedule:** it shows beginning/ending balances and interest and confirms the waterfall logic.
- **Returns:** it shows the cash flow series and IRR/MOIC outputs and confirms signs and ranges.
- **Sensitivity Tables:** it shows that each cell varies and confirms the base case lands where expected.

After each of the first four, Claude is to get your sign-off before building the next section.